Priya is building a mail assistant in TypeScript. Her small rule scripts need to star and archive messages and also show alerts in the browser, but she has been passing the mail client around through global variables.

The email-agent demo in the Claude Agent SDK demos repository (anthropics/claude-agent-sdk-demos) specifies a cleaner arrangement for its listeners, which are scripts that react to events such as incoming mail. The `EmailSyncService` class creates an `EmailAPI` instance and hands it to a `ListenersManager`, imported from `../ccsdk/listeners-manager`, together with a notification callback.

```typescript
import { ListenersManager } from "../ccsdk/listeners-manager";
import { EmailAPI } from "./email-api";

// inside the EmailSyncService constructor
this.emailApi = new EmailAPI();
this.listenersManager = new ListenersManager(
  this.emailApi,
  (notification) => this.broadcastNotification(notification)
);
```

The first argument lets listeners act on the mailbox. The second forwards their notifications to `broadcastNotification`, which sends them to connected WebSocket clients.